**Q: How do I get a list of all the service accounts in my Anthropic org through the API?**

Send a `GET` request to `/v1/organizations/service_accounts`. That is the List Service Accounts endpoint, part of the Claude API's beta organization API, and it returns the service accounts that belong to the caller's organization. The full URL is `https://api.anthropic.com/v1/organizations/service_accounts`.

Two things catch people on the first call. The endpoint needs an OAuth access token with the `org:admin` scope and rejects Admin API keys. It also pages its results, 20 per page by default, and omits archived service accounts unless you ask for them, so one bare request may not show every account.